The minimum Zoom MCP OAuth scopes, as listed in the zoom-mcp runbook of the partner-built Zoom plugin for Claude, are five permissions that the token should carry:

- `ai_companion:read:search` allows search across Zoom Meeting, Zoom Chat and Zoom Doc.
- `meeting:read:search` allows searching and viewing meetings.
- `meeting:read:assets` allows viewing a meeting's assets.
- `cloud_recording:read:list_user_recordings` lists all cloud recordings for a user.
- `cloud_recording:read:content` allows reading recording content.